**Portfolio AI Readiness: An Overview**

Anthropic's GitHub repository anthropics/financial-services includes a private-equity vertical plugin, and one of its skills is `ai-readiness`, titled "Portfolio AI Readiness". The skill scans a private equity portfolio for the highest-leverage AI opportunities and ranks where operating-partner time should be deployed. It takes in quarterly updates and financials from multiple portfolio companies ("portcos"), picks out quick wins at each one, and stacks them into a single ranked action list.

Three occasions are named for its use: quarterly portfolio reviews, annual planning, and deciding which companies get AI investment first. Trigger phrases include "AI readiness", "AI opportunity scan", "where should we deploy AI", "AI across the portfolio", "AI quick wins" and "which portcos are ready for AI".

The workflow has five steps. Claude connects to the portfolio data, runs a per-company scan, ranks opportunities across the portfolio, finds the replays (one successful play run at several companies), and writes the output.

That output is a single page for the operating partner, structured for a portfolio review, with five parts:

1. The top 5 opportunities across the portfolio, each with an owner and a 30-day first step.
2. Two or three replay playbooks that reach multiple companies at once.
3. One line per company marking it Go or Wait, and saying what unblocks each Wait.
4. A list headed "What we're NOT doing".
5. Aggregate EBITDA contribution, split between Year 1 quick wins and Years 2-3 scale.

The fourth part records opportunities that looked good on paper but failed one of the skill's readiness gates, so the operating partner does not have to relitigate them every quarter.